**Q: Checking my understanding of the `/one-pager` slide: four boxes, with the financials in a table at the lower left?**

Correct. The one-page strip profile made by the `/one-pager` command, in the Investment Banking plugin of Anthropic's anthropics/financial-services repository, uses a four-quadrant layout. The top-left quadrant holds the Company Overview as bullets, and the top-right holds Business & Positioning, also as bullets. Key Financials sit bottom-left in a table, as you said. The bottom-right quadrant is the one with alternatives: it carries either a stock chart plus shareholders, or recent news about the company.